Take an example Model Context Protocol (MCP) server at `https://mcp.example.com/v1/mcp` that does not implement Protected Resource Metadata (PRM). Since January 8, 2026, Claude.ai does not request `https://mcp.example.com/.well-known/oauth-authorization-server/v1/mcp` to find that server's authorization server metadata. The URL it does try leaves the `/v1/mcp` path off: `https://mcp.example.com/.well-known/oauth-authorization-server`. Anthropic's draft deprecation announcement in the anthropics/claude-ai-mcp GitHub repository calls this root-based discovery and says that, without PRM, metadata discovery uses nothing else.